The `agent` parameter of `client.beta.sessions.create` tells Claude Managed Agents (beta) which existing agent a new session uses. One accepted value is the plain ID, `agent.id`. Another is an object with `type: "agent"`, the `id` and the `version`. Either one is sent together with `environment_id`. Both forms in the TypeScript SDK:

```typescript
// Plain ID
await client.beta.sessions.create({
  agent: agent.id,
  environment_id: environment.id,
  async_tools: { type: "enabled" },
});

// Object that also names the version
await client.beta.sessions.create({
  agent: { type: "agent", id: agent.id, version: agent.version },
  environment_id: environment.id,
  async_tools: { type: "enabled" },
});
```